**Troubleshooting: common member reports in Claude Enterprise**

Several reports that reach a Claude Enterprise help channel can trace back to an admin setting. Check the setting first.

**A member cannot share a project or make one public.** Administrators are able to turn off project sharing or public projects. The restriction can cover the entire organization or apply by role, so compare the member's role with that of a colleague who can still share.

**Cowork is unavailable.** Cowork, the desktop agent mode, is enabled and configured by administrators for their organization. Confirm that it has been enabled.

**Visual content features are missing.** Claude Enterprise has admin controls for visual content generation features. Review how they are set.

**A member asks whether their feedback goes to Anthropic.** The answer depends on the organization's user feedback setting, which administrators configure.

**A member needs more usage.** Members can request more usage credits, and administrators review those requests. Administrators also buy usage credits and track them.

**A setting seems to have changed.** Look in the audit logs, which track admin changes together with user activity and conversation events.

**A manager cannot find adoption figures in the audit logs.** Those figures belong to a different tool. The usage analytics dashboard tracks adoption, usage patterns and seat utilization, meaning how much the organization's licenses are used.